**Support thread: Claude Opus 5 to Claude Opus 5.6 on Amazon Bedrock**

*Developer:* My service runs Claude Opus 5 through `bedrock-mantle` and counts tokens before each call. Which ID do I send for Claude Opus 5.6?

*Reply:* Amazon Bedrock's ID for the model is `global.anthropic.claude-opus-5-6`, and it applies to the `bedrock-runtime` endpoint, meaning the `InvokeModel` and `Converse` APIs. Since you call `bedrock-mantle`, look at that endpoint's supported models first. If Claude Opus 5.6 is absent, call `bedrock-runtime`. Token counting is one of the features whose support you should verify before changing endpoints, along with anything else your service relies on.

*Developer:* My current requests stay in one geography. Does that continue?

*Reply:* Not with that ID. The `global` prefix permits AWS to route requests worldwide. Staying in a single geography requires that geography's prefix, and Claude Opus 5.6 might not accept the one you use. Check which prefixes the model takes before you switch.

*Developer:* Endpoint and prefix are sorted, but some requests now fail with a 400 error. They worked on Claude Opus 5.

*Reply:* That can happen when the ID changes and the request body does not. Compared with Claude Opus 5, Claude Opus 5.6 does not allow you to disable thinking or to force a tool call. Omit `thinking` or set its type to `"adaptive"`, and use the `tool_choice` type `auto` or `none`. Two other differences deserve attention: the default effort is lower on Claude Opus 5.6, and each token costs less than on Opus 5. Those are not the only changes, so work through the Opus 5 migration checklist too.